**Q: I use auto mode in Claude Code daily. Is the automatic approval in Claude in Chrome the same idea, and can I turn it off?**

Yes on both counts. In Claude in Chrome, Claude automatically approves actions it determines to be safe, using the same mechanism as auto mode in Claude Code. A classifier reviews actions Claude is about to take, such as navigating to a new website or entering text into a page, and checks them against your original request. An action that doesn't match what you asked for is blocked. If you would rather keep approving Claude's actions manually, you can switch automatic approval off in your settings. Anthropic described this behavior in its August 26, 2026 general availability announcement.